Matching the workspace to a personal way of working comes down to where the panes sit. Chat, diff viewer, preview and terminal can each be picked up and dropped into a grid of the user's choosing, since no pane is excluded from rearrangement. This is the drag-and-drop layout that arrived in the Claude Code desktop app with Anthropic's April 2026 redesign.